**Q: Unexpected `iss` parameter on my Claude OAuth callback. Bug?**

It's expected. Claude Platform OAuth (beta) implements RFC 9207, authorization server issuer identification, and under that standard every redirect to your app carries the `iss` parameter. "Every" includes failures: when `auth.claude.com` sends an error back to your redirect URI, `iss` appears next to `error`, `error_description`, and `state`. Write your callback handler to expect it on both successful and failed authorizations.

Keep this redirect parameter separate from the `iss` claim inside a client assertion, the JWT your back end sends to authenticate your app. That claim holds your own identity provider's issuer.